# Worked example: tightening and testing the Claude Security check

Suppose a team runs the Claude Security plugin for Claude Code as a GitHub Action on pull requests, wants MEDIUM findings to stop a merge, and accepts a higher cost for a harder search. Its checkout step stays exactly as in the sample workflow, and two optional inputs are uncommented in the scan step:

```yaml
- uses: actions/checkout@v5
  with:
    ref: ${{ github.event.pull_request.head.sha }}
    fetch-depth: 0
    persist-credentials: false

- id: claude-security
  uses: anthropics/claude-plugins-official/plugins/claude-security
  with:
    anthropic_api_key: ${{ secrets.ANTHROPIC_API_KEY }}
    fail_on: medium
    change_scan_effort: high
```

`fail_on` names the findings that fail the job. The team picks from five values:

| Value | Findings that fail the job |
| --- | --- |
| `confident-high` | CRITICAL or HIGH, of high confidence |
| `high` (default) | Any CRITICAL or HIGH |
| `medium` | Any CRITICAL, HIGH or MEDIUM |
| `any` | Any finding |
| `never` | No finding |

A failed job alone does not stop a merge, so the team also makes `claude-security` a required status check.

`change_scan_effort: high` searches harder and costs more. The team leaves three other options commented out: `scan_drafts: "true"`, which adds draft pull requests to the scans, `model`, which takes a value such as `opus`, and `fast_mode: "true"`, which gives faster scans at a higher price.

For the test, an engineer opens a non-draft pull request that adds the workflow file and plants a shell command built from a request parameter. The flaw goes into code that the product really runs, because one in unused code can go unreported. It is kept out of preview deployments and deleted before the merge.